A theater ticketing company needs seat holds that expire, a change spanning the database, the checkout logic and the seat map. Out of habit, the engineer plans to reveal the requirements one message at a time and to search the result for unfinished functions afterward.

With Claude Opus 5, a different handoff works better. In agentic coding it performs best when it is given the complete task specification up front and left to run, and it completes full tasks rather than leaving stubs or placeholders. The engineer should therefore put everything into the opening request:

```text
Add expiring seat holds. Cover the schema change, release of expired holds,
checkout behavior when a hold lapses, and the seat-map display.
Requirements and edge cases follow in full below.
```

Multifile, end-to-end features like this one are among the difficult coding tasks where Claude Opus 5 is strongest.